Three developers at a language-learning company take turns changing their Claude Platform agents with the Anthropic Terraform provider (`anthropics/anthropic`). They pass the state file, Terraform's record of what it manages, around in a shared folder that the whole company can open.

State for this provider belongs in a remote backend instead. The backend should be encrypted, versioned, access-logged and access-controlled, and it should support locking. Only the pipeline that applies the configuration should be able to read it. Examples include:

- S3 with a KMS key and least-privilege IAM
- GCS with a customer-managed key
- HCP Terraform

The shared folder fails the access rule, since everyone can read it. The team should move its state to one of these backends and have a pipeline run the applies. HashiCorp's "Manage sensitive data" guide covers further practices.